**Q: I'm fairly new to Claude, and my team keeps jumping between a brainstorming board, a spreadsheet and chat. Has Anthropic put anything like that inside Claude itself?**

Anthropic introduced three products along those lines: Claude Whiteboards, Claude Sheets, and Claude Data. The announcement, titled "Introducing Claude Whiteboards, Claude Sheets, and Claude Data," sums them up in one sentence: "Now you can brainstorm on whiteboards, build sheets, and share data directly in Claude." For the workflow you describe, that covers brainstorming on a whiteboard, building a sheet, and sharing data, with all three activities taking place directly in Claude.